One model separates the Claude API from the Anthropic-managed offering on Google Cloud when it comes to thinking between tool calls. An agent on Claude Mythos 5.2, Claude Opus 5.6 or Claude Sonnet 4.6 has interleaved thinking in both places, through the Messages API or through Managed Agents, and every other listed model carries over likewise. The single exception, present on the Claude API but missing from Claude Models on Google Cloud (Anthropic managed), is Claude Mythos Preview.